The Claude Sonnet 5.6 price list contains five token rates and one discount. MTok stands for one million tokens.

- Input: $2 / MTok
- Output: $10 / MTok
- Prompt cache write, 5-minute: $2.50 / MTok
- Prompt cache write, 1-hour: $4 / MTok
- Prompt cache read: $0.10 / MTok
- Batch API: 50% off input and output

These numbers describe Claude Sonnet 5.6 specifically. The cache read price in particular differs by model, so $0.10 should not be carried over to other Claude models.